**Q: Any way to get pinged when Claude in Chrome is done?**

Yes. Open the Claude in Chrome extension settings and turn on notifications. After that, you're alerted in two situations: when Claude finishes a task, and when it needs your approval.

An email cleanup is a typical case. Claude scans your Gmail inbox for promotional messages, newsletters and automated notifications, and a desktop notification appears once the cleanup list is ready for you to review. This pairs well with background work, because Claude in Chrome continues scanning while you use other tabs. Keep Chrome open during that time, since the background work depends on it.